**Q: My understanding is that any error a Claude SDK raises for an API response gives me the specific error code, no matter which error class I caught. Is that correct?**

Yes, that is the rule. A Claude API error body has three fields, `error.type`, `error.message` and `error.details`, and inside the last one `error.details.error_code` names the specific failure. The rules the Claude SDKs share, as written in the CLAUDE.md contributor file of anthropics/anthropic-sdk-typescript, say that every error for an API response exposes all four, whichever class it is. Note the scope: the rule concerns errors for API responses. In the TypeScript SDK, an API failure is an `APIError` or a subclass of it.